# Decision guide: running Claude Haiku 5.5 as a subagent

Subagent tasks are among the uses that Claude Haiku 5.5 is built for, alongside classification, routing, and extraction, all of them high-volume and latency-sensitive. These questions help when wiring the model into an agentic loop on the Claude API.

**Does the model need an explicit budget for the loop?** Use task budgets, a beta feature. Context awareness tags aren't injected on Claude Haiku 5.5, which differs from Claude Haiku 4.5, so a design that relied on them needs to change.

**Was thinking sized with `budget_tokens`?** That setting belongs to manual extended thinking, which fails with an error on Claude Haiku 5.5. Move to adaptive thinking, where the model determines how much to think.

**Does the subagent operate a computer or a browser?** For computer control, specify `computer_toolset_20260801`, because `computer_20250124` produces an error on Claude Haiku 5.5. Deployments on Amazon Bedrock may also use `computer_20251124`. For browser work, Claude Haiku 5.5 adds the browser use tool, which is new relative to Claude Haiku 4.5.

**What happens if a step is declined?** Safety classifiers can decline a request to Claude Haiku 5.5, and the response then has `stop_reason: "refusal"`. The loop needs its own branch for that value, since no server-side fallback is available. Subagent prompts should also be stripped of instructions that tell the model to write out its reasoning.